# Troubleshooting `clear_at` validation errors in the Claude Messages API

A turn-scoped system message is a `role: "system"` entry in `messages` with `clear_at: "next_user_message"`. The model receives its text only until a later user message exists. The feature is in beta on the models and platforms that support mid-conversation system messages, such as Claude Opus 5.6. In the errors below, the index `3` identifies the offending message.

**`messages.3.clear_at: Extra inputs are not permitted`**
The beta header is missing. Add `mid-conversation-system-clear-at-2026-08-21` to the `anthropic-beta` header. If you call the InvokeModel API on Amazon Bedrock (`bedrock-runtime`), the value belongs in the `anthropic_beta` array of the request body instead.

**`messages.3.clear_at: clear_at is only permitted on role 'system' messages`**
The field sits on a message with a different role. Only system messages can carry it.

**`messages.3.clear_at: Input should be 'next_user_message' or 'never'`**
The value is unrecognized. These two strings are the only choices, and `"never"` is the default.

**`messages.3: a turn-scoped system message supports text blocks only (clear_at: 'next_user_message')`**
The content includes something other than text. Valid `content` is a string or one or more `text` blocks. A `tool_addition` or `tool_removal` block, which changes the available tools, causes a 400 error here. Move it to its own `role: "system"` message that has no `clear_at`.

**`messages.3: output_config is not permitted on a turn-scoped system message (clear_at: 'next_user_message')`**
This 400 error has the same remedy: send `output_config` in a separate system message without `clear_at`.

**`messages.3.content.0: cache_control is not permitted on a turn-scoped system message (clear_at: 'next_user_message')`**
A block in the message has a prompt caching breakpoint. Remove it and set the breakpoint on the last block of the user turn before the message.